**`agent` and `self` entries in `multiagent.coordinator.agents`**

`agent` and `self` are the two attributes available to an entry of `multiagent.coordinator.agents` in `anthropic_beta_bedrock_agent`, the Anthropic Terraform provider's resource for a Managed Agents agent on Amazon Bedrock. `agent` has the optional fields `id` and `version`, and `self` is empty. One warning applies to `self`: if that entry is replaced with another agent outside Terraform, the plan does not show the change.

```terraform
agents = [
  { self = {} },
  { agent = { id = var.agent_id, version = 1 } },
]
```